**The `components` field of a PluginVersion**

`components` is an array on the PluginVersion object that says what an uploaded Plugin version contains. Its value is null when the contents were not enumerated. In a sample response from the Claude API's Create Plugin Version endpoint, the single entry has `description`, `name` and `type`:

```json
"components": [
  {
    "description": "description",
    "name": "review-pr",
    "type": "skill"
  }
]
```

Here the version holds a skill named `review-pr`. The Plugins API is limited to Claude Enterprise organizations and excludes Claude Platform (Claude Console) organizations and organizations with HIPAA readiness enabled.